Over 350,000 customers worldwide use the products of one large Australia-based software maker, whose lineup covers Jira, Confluence and more than 20 others. That company is Atlassian. Its customers are asking AI to take on more of the real work itself, Anthropic's Atlassian case study reports, and the longest-running and most complex share of that work goes to Claude, which runs on a platform Atlassian built with Google Cloud.